**Decision Guide: Where to Go for Claude API Capacity Questions**

Questions about Claude API rate limits lead to different places, and sometimes to no action at all. Match your situation to one of the cases below.

**You want to be placed in a usage tier.** Do nothing. Anthropic assigns Claude API usage tiers automatically, and no action on your side is needed. A deposit or purchase is not a route to a higher tier either.

**You want higher limits than you have now.** Make the request in the Claude Console. It becomes available when your usage amounts to at least 50% of your current limits, so check how much of them you consume before you plan on this route.

**You want custom limits or committed capacity.** Talk to Anthropic's sales team. Consider a company that is preparing a large launch and wants capacity committed to it: sales is the right contact for that conversation, and the same holds for a customer who needs rate limits tailored to its own case.

**You want to understand the system in more depth.** Read the Claude Platform Docs, which cover both rate limits and usage tiers at greater length.

The two routes to more capacity are easy to confuse. An ordinary increase is requested in the Claude Console and carries the 50% usage condition, while custom limits and committed capacity are matters to raise with sales.